Class discussions in one earth science room keep ending the same way: students look at the teacher and wait for the right answer. A student teacher placed there wants them talking to each other instead. The Scientific Argumentation phase in Anthropic's `k12-lesson-plan-creation` skill, 15 minutes in a grades 9–12 science lesson, is built that way.

Discourse is student-to-student, and the teacher probes rather than directs. Students cite specific data and quantitative evidence, bring competing explanations or models into the open, and evaluate them. One question is required: "What evidence would make you change your mind?"

The class always debriefs the quality of its argumentation as well as the content. The skill supplies these prompts: "Did we distinguish between a claim and evidence? Whose idea changed because of someone else's evidence?"